Someone who wants to draft a document with Claude, revise it by hand, request another round of changes, and send colleagues a link, all without copying the text into a separate tool, is looking for Claude Docs. In this feature, Claude opens with a few questions to clarify what is needed, writes the draft visibly on screen, and adds comments giving the reasons for its decisions. The result is a living document that the person, their collaborators, and Claude keep working on.